**Why a shared CA is unsafe for a tunnel's server certificate**

Picture someone who holds a connect token for your Claude Enterprise MCP tunnel and can also request certificates from the certificate authority (CA) behind your proxy. With a certificate for the tunnel domain, that person can impersonate the proxy. The defense is a self-signed root CA that serves the tunnel alone. Directly from it, you issue `tls.crt` and `tls.key`, covering every route's hostname (`docs.abc123.tunnel.anthropic.com`, for example) or the wildcard `*.<your-tunnel-domain>`. These rules belong to the "Your own server certificate" option.